By the fourth request of a Claude API tool loop, the context holds more than the tool calls and their results. It also holds the reasoning that Claude produced in requests one through three, because all four requests are part of a single assistant turn and Claude is continuing the same response. This happens on every model, Claude Sonnet 5.5 and Claude Opus 5.6 included. The content being carried forward is thinking, returned in `thinking` blocks. The application has to send those blocks back: dropping all of them loses the reasoning even when no error appears.